Recommended values, open questions, and a statement of what went unread: these are what a developer receives from Claude Code's security check of a Claude Managed Agents (beta) agent. The recommended values come paired with the settings to change, and the questions are ones that only the developer can answer. None of the recommendations get applied, because the check is read-only and modifies nothing. It is started with `/claude-api managed-agents-secure`, which belongs to the `claude-api` skill bundled with Claude Code and compares the agent with "Secure your Managed Agents deployment".